**What should I log to catch reasoning lost on a model switch? I looked for a diagnosis header after routing Claude Fable 5.1 history to Claude Opus 5 and found none.**

You won't find one: the diagnosis header belongs to the prefix check, which tests whether the history before a `thinking` block was edited. Your case is the model check, where the current model cannot read a block that another model produced. With the preserved-thinking beta header on, the Claude API reports every such dropped block as its own entry:

```
{"type": "thinking_dropped", "reason": "model_binding_mismatch", "path": ...}
```

Claude Opus 5 cannot read Claude Fable 5.1's blocks, so expect one entry per block. Send the beta header and log entries whose `reason` is `model_binding_mismatch`.